Someone reading a workbook needs to know where a typed-in figure came from. A number supplied by the user gets a plain statement to that effect, while a number with a real origin gets a citation such as `Source: Company 10-K, FY2024, Page 45, Revenue Note, [SEC EDGAR URL]`. The note goes in a cell comment or in an adjacent cell at a table's end, and it applies to every assumption as well as every hardcoded number. Anthropic's xlsx skill, in the anthropics/skills repository, gives Claude this requirement.